**If BlueFlame AI's clients are so good at finance, why don't they build their own analysis tools?**

Many have nobody on staff to build them. Ed Chu, CTO at BlueFlame AI, put it this way in Anthropic's case study: "Our clients are very sophisticated in terms of finance and analytics, but they often don't have in-house development teams." These lean teams have to analyze vast amounts of unstructured data, for example private equity deal rooms full of documents. For that work they need enterprise-grade tools that require no technical expertise, which BlueFlame supplies through its Claude-powered platform.